**tmux `allow-passthrough` for Claude Code hook notifications**

`allow-passthrough` is the tmux option that lets OSC sequences, including the notifications Claude Code emits for a hook's `terminalSequence` field, reach the terminal application. In tmux 3.3 or later it has to be turned on. The value `on` permits only panes that tmux is showing. The value `all` also permits other panes in a session you're attached to, and it requires tmux 3.4 or later. Either setting covers every program in those panes, not only Claude Code.